Lowercase letters, digits and hyphens are the whole alphabet available for labeling an Agent Skill, so capitals, spaces and underscores are out. Even a label built only from allowed characters fails if it includes `claude` or `anthropic`, since both are reserved words. For a Skill that drafts quarterly reports, `q3-report-writer` fits and `claude-report-writer` does not:

```yaml
name: q3-report-writer
```

These rules apply to the `name` field in the YAML frontmatter of `SKILL.md`.